**Case study: redesigning a record shop's React storefront with Claude Opus 4.6**

A developer asked Claude Opus 4.6, through the Claude API, for a React storefront for a record shop. The first draft set its text in Roboto, placed a purple gradient on a white background, and put small hover effects on nearly every element. The developer compared the draft with Anthropic's sample frontend system prompt, which sits in `<frontend_aesthetics>` tags, and found each choice addressed there.

**Type.** Roboto appears among the overused families, next to Inter, Arial and system fonts. Swapping in Space Grotesk would not satisfy the prompt either, because the prompt cites that font as a common choice Claude converges on across generations. It asks for distinctive fonts that elevate the design.

**Color.** Purple gradients on white are named as a cliché. The positive instruction reads:

```text
- Color & Theme: Commit to a cohesive aesthetic. Use CSS variables for consistency.
Dominant colors with sharp accents outperform timid, evenly-distributed palettes. Draw
from IDE themes and cultural aesthetics for inspiration.
```

**Motion.** The prompt wants animations for effects and micro-interactions, with attention on high-impact moments. One well-orchestrated page load, with reveals staggered through `animation-delay`, creates more delight than scattered micro-interactions. Since this storefront is React, the prompt calls for the Motion library when it is available; for HTML it prioritizes CSS-only solutions.

The developer added the full snippet to the system prompt for the next round and noted two places to read further. One is the blog post at https://www.claude.com/blog/improving-frontend-design-through-skills. The other is the full skill definition in the `anthropics/claude-code` GitHub repository, at `plugins/frontend-design/skills/frontend-design/SKILL.md`.